Collecting the IDs of all message batches into a slice should not involve tracking page boundaries, and with the Anthropic Go SDK it doesn't. An iterator moves from item to item and fetches the next page from the Claude API as required. Errors are read from the iterator after the loop, so that check belongs at the end. The iterator comes from `client.Messages.Batches.ListAutoPaging()`, one of the SDK's `.ListAutoPaging()` methods.

```go
var ids []string
iter := client.Messages.Batches.ListAutoPaging(context.TODO(), anthropic.MessageBatchListParams{
	Limit: anthropic.Int(20),
})
for iter.Next() {
	ids = append(ids, iter.Current().ID)
}
if err := iter.Err(); err != nil {
	panic(err.Error())
}
```